Imagine a reporting job in a Claude Enterprise organization that starts calling a new endpoint with its existing Enterprise Admin API key. If the key wasn't created with a scope that this endpoint requires, the job receives `403 Forbidden`, along with an error message listing the accepted scopes. Editing the key won't help, since its scopes can't be extended once it exists. For that reason, the full list of scopes that the program needs should be settled before anyone creates the key.